A people operations assistant at a logistics company is asked to prepare welcome plans for three warehouse planners. Before she opens Claude, she wants to collect the details once, so that she doesn't have to go back to each hiring manager with follow-up questions.

The `/onboarding` skill in Anthropic's HR plugin (repository anthropics/knowledge-work-plugins) asks the user for five inputs:

- **New hire name**: who is starting
- **Role**: what position they are taking
- **Team**: which team they are joining
- **Start date**: when they start
- **Manager**: who their manager is

All five appear in the header of the finished plan, which shows name and role in the title, with start date, team and manager on the line below. If the assistant gathers those five items for each planner, she has everything the skill asks for.